**easel, the chart-drawing mod in Claude Code**

easel is a mod built into Claude Code that draws charts. It was added in version 2.1.330 on November 20, 2026. It draws in two situations: when a person asks for a chart, and under metrics results that come from MCP (Model Context Protocol). The release made it available on Pro and Max plans and, where available, on Team and Enterprise plans, on macOS and Linux. Automatic charts can be turned off in `/config`.